**The per-session certificate file**

A Claude Code self-hosted runner can verify Anthropic-managed git against both the host's usual certificate authorities and your private ones. It combines the system CA bundle on the runner host with the certificates you supply and writes the result as a certificate file for each session. The runner's own clone and fetches use that file, and the environment variable that named your certificates isn't passed to them. That variable is `GIT_SSL_CAINFO`. The behavior needs v2.1.283 or later and is part of self-hosted environments, a public beta on Team and Enterprise plans.